**`cwd` and `allowed_tools` in `ClaudeAgentOptions`**

`cwd` and `allowed_tools` are two `ClaudeAgentOptions` settings in the Python Claude Agent SDK that together replace hand-rolled file tools. `cwd` points the agent at a directory, and `allowed_tools` names the built-in tools to allow. In the Claude Cookbook vulnerability detection agent (April 22, 2026), `Read`, `Grep` and `Glob` scoped to the target directory are the whole scaffold of the find agent. `ENGAGEMENT_CONTEXT` is the assessment's scope statement, and `MODEL_NAME` is `"claude-opus-4-7"`.

```python
find_options = ClaudeAgentOptions(
    model=MODEL_NAME,
    cwd=str(TARGET_DIR),
    system_prompt={"type": "preset", "preset": "claude_code", "append": ENGAGEMENT_CONTEXT},
    allowed_tools=["Read", "Grep", "Glob"],
    disallowed_tools=["Bash"],
)
```